**Smallest end-to-end example of typed Claude responses in Ruby?**

*I learn best from something whole. What does the entire round trip look like?*

The feature is structured outputs, and in the Claude Ruby SDK the round trip has three steps. First, describe the shape by subclassing `Anthropic::BaseModel`. Second, hand that class to `client.messages.create` as `output_config: { format: Output }`, next to `model`, `max_tokens` and `messages`. Third, read the typed object from `message.parsed_output`.

```ruby
class Output < Anthropic::BaseModel
  required :city, String
  optional :nickname, String
end

message = client.messages.create(
  model: Anthropic::Model::CLAUDE_OPUS_5_6,
  max_tokens: 1024,
  messages: [{ role: "user", content: "name a port city" }],
  output_config: { format: Output }
)

message.parsed_output
```

Here `client` is your SDK client. The value of `format:` is the class itself, and the last line returns an `Output` instance holding the fields you declared.